A bicycle-shop chain is relocating its fitting advisor from Microsoft Foundry to Amazon Bedrock, and some repair-bench sessions built with the Claude Agent SDK will come over from a sister organization. The plan is to restart every chat from a blank history.

Restarting isn't needed. Under preserved thinking, the feature that decides which returned thinking blocks (Claude's earlier reasoning) can be used, a move to another account or cloud platform works like a model switch: keep sending the full history. Blocks from account-bound models such as Claude Opus 5.6 are dropped, unbilled, outside their own or a linked account, and the request doesn't fail.

The imported sessions are the exception. In Claude Code and the Claude Agent SDK, a conversation from another organization can get a 403 error. Separately, the API can drop blocks from an account that isn't in good standing.